**Q: Is it true that someone at CircleCI said their Chunk agent wouldn't exist without Anthropic's SDK?**

Yes. Michael Webster, Principal Engineer at CircleCI, said, "We could not have built Chunk without the Claude Agent SDK." Chunk is CircleCI's autonomous CI/CD maintenance agent, and the SDK is a collection of tools for building agents on top of Claude Code. Webster explained: "If we had tried to do this three years ago, the amount of work to support all the language variations, framework integrations, and toolchain connections would have been prohibitive." He also said, "Claude allowed us to bring Chunk to market faster than we would have otherwise."